A developer running an events site finds that guests who skip the email box sometimes hit an error when joining the embedded Zoom meeting. His code copies every form value into the join call, including empty ones. The site uses Client View from the Zoom Meeting SDK for Web.

The Client View skill in the partner-built Zoom plugin (anthropics/knowledge-work-plugins) warns that passing undefined for some optional fields can cause runtime join errors. Its example builds the `ZoomMtg.join()` payload from `signature`, `meetingNumber`, `userName`, `passWord` and the two callbacks, then adds `userEmail`, `tk` and `zak` only when they hold real values:

```javascript
const joinPayload = {
  signature: signature,
  meetingNumber: meetingNumber,
  userName: userName,
  passWord: passWord,
  success: (res) => console.log('Joined meeting'),
  error: (err) => console.error('Join failed:', err)
};

if (userEmail) joinPayload.userEmail = userEmail;
if (tk) joinPayload.tk = tk;
if (zak) joinPayload.zak = zak;

ZoomMtg.join(joinPayload);
```